**Fewer git approvals and automatic upstream branches in Claude Code**

Two git chores shrank for Claude Code users on November 14, 2025. A larger set of safe git commands could run with no approval step, and the upstream branch was set automatically in one specific case. That case was teleporting a session from the web. Both behaviors shipped in Claude Code version 2.0.41.